Pressing keys such as "Escape", "Tab", "BackSpace" or "Return" in a browser controlled through Claude's beta Messages API is done by writing the key's common name. The reference says that common names like these are supported. The browser toolset action that recognizes them is `key`, whose input type is `BetaBrowserKeyInput`.